`title` and `artifact_type` label an entry in the `artifacts` array, while `id` and `version_id` identify it. The array is part of a message from Get chat messages in the Claude Compliance API for Claude Enterprise. Each entry stands for a versioned document, for example code or Markdown, that the assistant generated or updated in that response.

```json
{
  "id": "claude_artifact_01HqRsTuVwXyZa2BcDeFgH4J",
  "version_id": "claude_artifact_version_01KmNpQrSt3UvWxYz5AbCdEfG",
  "title": "Dashboard Requirements Draft",
  "artifact_type": "text/markdown"
}
```

Code artifacts (ID prefix `cart_`) are not listed here, and a Research report can be missing as well.